# Design Note: Tracing for a Multi-Model Claude Application

## Goal

Our team wants OpenTelemetry traces in order to debug failed or slow requests, follow token spend and latency, and build evals from real traffic. We also want every Claude request visible inside our application's own traces, tied to the user or feature that sent it. OpenTelemetry is vendor neutral and most observability platforms support it. It records a request as a trace made of spans, where each span is one step such as a model request or a tool use.

## What we need captured

Our traffic consists of Messages API, Message Batches API, and Sessions API requests, and we need token usage. SDK tracing (from the Anthropic SDK) and API tracing (from the Claude API) each capture all four.

## Platform check

The feature is stable on the Claude API, Amazon Bedrock, Amazon Bedrock (bedrock-runtime), Claude Platform on AWS, Microsoft Foundry, and Claude Models on Google Cloud in both its Anthropic managed and Google managed forms. API tracing is narrower: only the Claude API, Claude Platform on AWS, and Claude Models on Google Cloud (Anthropic managed) support it. We run on the Claude API, so both kinds are open to us.

## Model check

Any model we adopt must be among those supported: `claude-haiku-4-5-20251001`, `claude-haiku-5-5`, `claude-sonnet-4-6`, `claude-sonnet-5`, `claude-sonnet-5-5`, `claude-sonnet-5-6`, `claude-opus-4-5-20251101`, `claude-opus-4-6`, `claude-opus-4-7`, `claude-opus-4-8`, `claude-opus-5`, `claude-opus-5-5`, `claude-opus-5-6`, `claude-mythos-preview`, `claude-mythos-5`, `claude-mythos-5-1`, `claude-mythos-5-2`, `claude-fable-5`, `claude-fable-5-1`, and `claude-fable-5-2`.

## Decision

We begin with SDK tracing, since all our clients use the Anthropic SDK and it requires no permission. We will register a tracer provider in code.